Someone clearing the record, or Anthropic deleting the data along with the whole organization, marks the end of storage for a statement about a security control made in claude.ai. Until then, Anthropic holds on to both the structured fields and the written comment. This is the baseline retention rule for attestations made on the Security posture page.